**I rewrote the internals of one of my Claude API tools from a SQL query to a cache lookup. Do I need to send Claude the new code?**

No, and it never had the old code either. For a user-defined tool, Claude never receives your implementation. Two things reach it: the schema you provided and the result your application returned in the `tool_result` block.

Whether the function behind the tool queries SQL, reads a cache or calls another service is therefore invisible to Claude, except through the output you send back. The same rule applies in the other direction: anything that exists only inside your function's code isn't available to the model unless it appears in the schema or in a returned result.